A hobbyist has just flashed a small handheld board and sees a creature with its eyes closed, breathing slowly. Nothing else happens, and she wonders whether the device is talking to her laptop at all.

The example desk pet in Anthropic's claude-desktop-buddy repository shows the answer on its face. Closed eyes and slow breathing are the `sleep` state, whose trigger is that the bridge, the Bluetooth Low Energy (BLE) link to the Claude desktop app, is not connected. When the bridge is connected and nothing is urgent, the pet is in `idle` instead, blinking and looking around.

To move from one to the other, she enables developer mode in the app (Help → Troubleshooting → Enable Developer Mode), opens Developer → Open Hardware Buddy…, clicks **Connect** and picks her device from the list. Once paired, the bridge auto-reconnects whenever both sides are awake.